**The prompt cache and a change of thinking mode**

The Claude API's prompt cache counts a request's thinking settings as part of the cached prompt. When an application moves from extended thinking (`"enabled"` with `budget_tokens`) to adaptive thinking (`"adaptive"` with `output_config.effort`), those settings change. As a result, the first request sent after the switch misses the cache, even if its messages stay the same as before.